**Declined versus no response in the supplier-quote-request skill**

The supplier-quote-request skill in the Claude for Manufacturing plugin assigns six statuses to suppliers invited to bid: `drafted`, `sent`, `responded`, `declined`, `no response` and `extended`. Two of them describe a supplier with no bid on file, and the skill keeps them strictly apart.

| | `declined` | `no response` |
|---|---|---|
| Evidence | The supplier said in writing that it will not bid | The due date passed with nothing received |
| What accompanies it | A citation of that statement | Days past due, computed in code from today's date and the due date, placed in the figures block |
| Reached by silence | Never | Yes, once past due |

An inbox search does not narrow the gap. With M365 connected, the skill allows a read-only search for the event reference, but a miss is reported as "no reply found by search" and nothing is inferred from it.

The distinction carries up to the whole sourcing event through the rule "never close on silence". An event remains open until the buyer closes it or records a decision. A quiet supplier does not end it, and neither does a passed due date or the arrival of most bids. Every run gives a computed count of how many responded out of how many were sent, and names those who have not.

An open event does not block analysis. The bid comparison may run on the bids in hand, provided it states the gap, as in "2 of 3 bids; Example Metalworks has not responded, 6 days past the 28 Oct due date". Whether to wait for the missing bid is part of the decision, and the decision belongs to the buyer.